When one cluster of research notes keeps growing, it probably holds several themes, and the fix is to split it. When a note fits nowhere, it can stay outside every cluster, because outliers are interesting. And the act of sorting notes matters as much as the finished groups, since doing it builds shared understanding. All three points are affinity mapping tips from the synthesize-research skill, which belongs to Anthropic's product-management plugin in the GitHub repository anthropics/knowledge-work-plugins.